**Q: I do all my Claude Code work inside VS Code, and having a link pop open a separate terminal window is a bit annoying. Is there a link that stays in the editor?**

There is, and it uses a different URL. A `claude-cli://` deep link opens Claude Code in a new terminal window. The Claude Code VS Code extension registers a URL handler of its own at this address:

```text
vscode://anthropic.claude-code/open
```

Opening that URL gives you a Claude Code editor tab in VS Code rather than a terminal window. Pick the scheme by where you want the session: `vscode://anthropic.claude-code/open` for an editor tab, `claude-cli://open` for a terminal.